After every research interview, a product manager opens her meeting assistant, copies the summary, pulls out key moments and checks her team's other calls. She would like those steps automated and asks which parts of MeetGeek can be reached from outside its own app. The MeetGeek MCP Server, listed in the Claude marketplace, exposes core MeetGeek features such as meeting management, detailed metadata, full transcripts, summaries, highlights, insights, team-level views and recording uploads. Her routine lines up with three of them: summaries, highlights and team-level views. The listing says that exposing these features allows teams to automate post-meeting workflows and to extend MeetGeek's value beyond its native interface, meaning the screens of MeetGeek itself.